**Worked example: estimating a Claude Opus 4.8 bill**

A team runs a document assistant on Claude Opus 4.8 and wants to price its workload. All rates below are per million tokens (MTok).

*Step 1: base rates.* Claude Opus 4.8 charges $5 / MTok for input and $25 / MTok for output. A month with 20M input tokens and 4M output tokens costs 20 × $5 + 4 × $25 = $200.

*Step 2: the batch alternative.* Requests sent through the Batch API are discounted 50% on input and on output. Run entirely as batches, the same month costs $100.

*Step 3: prompt caching rates.* Caching on Claude Opus 4.8 has three prices:

| Operation | Price / MTok |
| :-- | :-- |
| 5-minute cache write | $6.25 |
| 1-hour cache write | $10 |
| Cache read | $0.50 |

Writing 1M tokens to the 5-minute cache and then reading 10M tokens from cache costs $6.25 + $5 = $11.25. Those 11M tokens at the base input rate would cost $55.

*Step 4: avoid carrying the ratio to other models.* The $0.50 read price is 10% of the $5 input price, but that percentage depends on the model. Claude Opus 5.6, Claude Opus 5.5, Claude Sonnet 5.6 and Claude Sonnet 5.5 charge 5%. Claude Fable 5.2, Claude Mythos 5.2, Claude Fable 5.1 and Claude Mythos 5.1 charge 2.5%.

*Step 5: compare with the current Opus.* Claude Opus 5.6 costs $4 for input and $20 for output, so the uncached month from step 1 would be 20 × $4 + 4 × $20 = $160, assuming equal token counts. Its cache reads work out to 5% of $4, or $0.20 / MTok.